`mail.username` is the name that a self-hosted Claude Managed Agents server signs in to the SMTP server with. Its environment variable is `CMA_MAIL__USERNAME`, and it has no default. The setting works as a pair with `mail.password`: set both or set neither. With only one of the two in place, the server can't send email.